Model choice sets the intelligence ceiling of a Claude API application, and for that reason cost optimization reaches it only after every lever that leaves the ceiling alone. One exception exists. A project that has an eval and is running a hillclimb loop (one change at a time against the eval, kept or reverted) explores model and effort combinations early, because the eval can detect a stronger model at lower effort being the cheaper option. Without an eval that case is invisible, and a model swap stays the riskiest change.